# Host and participant compared in Zoom Video SDK cloud recording

The Zoom plugin's recording guide for the Zoom Video SDK for Web, kept in the anthropics/knowledge-work-plugins repository, divides the roles plainly: only the host or manager can control cloud recording, and regular participants can only give consent. Its example React component, `RecordingControls`, shows how that split appears on screen.

| Element | Host (`isHost` is true) | Regular participant |
|---|---|---|
| Recording buttons | Shown when `canRecord` is also true | Not shown |
| Recording indicator | Shown while recording or paused | Shown while recording or paused |

**Buttons.** The controls sit behind the condition `isHost && canRecord`, where `canRecord` holds the result of `recordingClient.canStartRecording()`. A qualifying host sees "Start Recording" when the session is neither recording nor paused, "Pause" and "Stop" during recording, and "Resume" and "Stop" during a pause. These await `startCloudRecording()`, `pauseCloudRecording()`, `resumeCloudRecording()` and `stopCloudRecording()`, each inside try/catch.

**Indicator.** Both roles get the same label. It appears for `RecordingStatus.Recording` as "Recording" and for `RecordingStatus.Paused` as "Recording Paused". The guide recommends such an indicator so that participants know a recording is under way.

**Consent.** Individual recording requires participants to consent, and an app handles this by listening to the `individual-recording-change` event. The component's dialog asks "The host would like to record this session. Do you consent?" and offers Accept and Decline buttons. Each button awaits its SDK call and then hides the dialog:

```typescript
const acceptConsent = async () => {
  await recordingClient.acceptIndividualRecording();
  setShowConsent(false);
};

const declineConsent = async () => {
  await recordingClient.declineIndividualRecording();
  setShowConsent(false);
};
```